**How the litigation-legal cold-start interview paces its questions**

The litigation-legal plugin, in the GitHub repository anthropics/claude-for-legal, is set up through a skill called `/cold-start-interview`. The interview collects a user's answers and writes them to a practice profile, a CLAUDE.md file that the plugin's other skills read. Several of its instructions govern how Claude asks.

The first is an assumption that the answer already exists in writing. A company description, playbook, escalation matrix, style guide, handbook, jurisdiction list or matter portfolio is probably on file, so Claude is told to request a link or a paste before asking anyone to type it from memory. For anything longer than a sentence, the default wording is "Paste a link or a doc, or give me the short version."

Volume is capped at 2-3 answerable prompts per turn, and subparts count: a single question with 5 subparts is 5 questions. The test is whether the user can answer without scrolling. Structured tap-through questions are preferred where possible.

Some questions cannot be tapped through. For those, the skill has Claude say "This one needs a typed answer — I'll wait" and hold the next question until a reply arrives. According to the skill, this matters most in the case-theory section of the firm-associate path, where Claude should not paraphrase a half-answer and push on.

The same waiting rule covers seed documents, which are exemplars such as a board memo, hold template, demand letter, risk memo, case theory memo or seed brief. The user may paste the contents, share a file path or say "skip for now," and a skip is flagged as a gap in the practice profile to be filled later.